**Q: I'm new to this. When a workflow in anthropics/claude-code passes `--permission-mode auto`, doesn't that mean any tool call just goes through?**

It doesn't. The `CLAUDE.md` file in anthropics/claude-code describes auto permission mode as a protection. With `--permission-mode auto` passed to the Claude Code action in `claude_args`, a tool call that needs permission and isn't covered by the step's allowed tools runs only if Claude Code's safety review passes it. A call that doesn't pass the review doesn't run.

One condition applies: `CLAUDE.md` says to use `claude-opus-4-6` or a newer model, since on an older one Claude Code falls back to its default permission mode. It also says to allow only the tools that the job needs.